With the old stack stopped and the tunnel archived, four jobs still separate you from restored service after an MCP tunnel compromise in Claude Enterprise. Connector removal comes first and belongs to an Owner. Reporting to Anthropic and investigating follow it. Third is the deletion of the stored credentials, and the last job is shared: the engineer who runs the stack and the Owner set up a new tunnel together. That sequence completes the response to a compromise, which shuts a tunnel down and replaces it.